# Memo: ground rules for the shared product-facts agent

**To:** platform team
**Subject:** running Claude Managed Agents with a reference memory store on our own workers

We are giving the release-notes agent a memory store of product facts, attached with `access: "read_only"` in a self-hosted sandbox. Our worker downloads the store to a directory under `/mnt/memory/`. Four rules follow.

**Send the beta header.** Memory stores in self-hosted sandboxes belong to the Managed Agents API on the Claude API. The capability is in beta on every model, so switching models does not change its status. The required header value is `managed-agents-2026-04-01`.

**Restrict the agent's tools.** The access mode keeps the store safe, but we also want the sandbox copy to stay as downloaded. That takes two measures at once: the agent runs with `bash` disabled, and it gets no custom tool or MCP server that writes to the sandbox's filesystem. Anyone proposing a new tool for this agent should state whether it writes there.

**Mount nothing at the store's path.** A read-only volume there looks like added safety and causes a failure instead. The mount creates a directory at the path, and a worker that finds the path occupied fails the work item. The worker creates that directory itself when it claims a session.

**Record the data-handling status correctly.** For the service catalog entry: Managed Agents is not HIPAA eligible, and no sub-feature is exempt, self-hosted memory stores included. It is also not eligible for zero data retention (ZDR), apart from self-hosted Managed Agents under Legacy ZDR. Both statuses cover `/v1/agents`, `/v1/sessions` and `/v1/environments`.